When each customer of a remote MCP server has a different address, Claude needs a rule for which user-entered URLs to accept. The developer provides that rule as an anchored regular expression, such as `^https://[a-z0-9-]+\.mcp\.example\.com/mcp$`, and a URL that fails to match is not accepted. Because Claude converts the host of the user's URL to lowercase before comparing it, the expression's host portion has to stay lowercase too. In the Claude connector submission portal's **Connection** step, this option is named **URL pattern**.